**Q: My Claude Code mod runs a build through `$.process.run`. It stops at about half a minute, and on other runs the end result seems to be missing some log output. What's going on?**

You are meeting two separate limits. `$.process.run` times out after 30 seconds by default. The timeout can be longer, but 10 minutes is the most it allows, so a build that needs more than that won't fit in one call.

The missing output comes from a size cap: `stdout` and `stderr` are limited to 4 MiB each. You can tell whether this happened without guessing. `isStdoutTruncated` is `true` when `stdout` was cut, and `isStderrTruncated` is `true` when `stderr` was cut. Check those flags before treating the output as complete.